Before each workday, Hannah, a sales engineer, goes through tomorrow's calendar, finds the people from other companies, searches for each company, and writes a line about what it does. The routine has her jumping between half a dozen tabs.

Claude Code can run this kind of job, which spans several websites, once it is connected to the Claude in Chrome extension. Claude works across browser tabs, gathering information on one site and using it on another. Since it shares her browser's login state, her signed-in calendar is reachable. After starting `claude --chrome`, she writes:

```text
Check my calendar for meetings tomorrow, then for each meeting with
an external attendee, look up their company website and add a note
about what they do.
```

The actions run in a visible Chrome window in real time. Chrome integration requires a direct Anthropic plan (Pro, Max, Ultra, Team, or Enterprise) and signing in with `/login`.